File tools in a self-hosted sandbox for Claude Managed Agents stay inside the working directory unless you open up more locations. To let `glob`, `grep`, `read`, `edit` and `write` use another directory, list it in `allowed_roots` (`allowedRoots` / `AllowedRoots` in other SDK spellings). To stop `edit` and `write` from changing a location, put it in `read_only_roots` (`readOnlyRoots` / `ReadOnlyRoots`). Memory store directories need no manual entry when `EnvironmentWorker` runs the session, as it registers them itself. The SDK component enforcing these limits is `AgentToolContext`.